`CreateVideoContainer` is the Custom UI manager method in the Zoom Meeting SDK for Windows that places a video container inside an app's own Win32 window. It takes the container pointer's address, the window handle and a rectangle obtained from `::GetClientRect`. The Zoom plugin's example in Anthropic's knowledge-work-plugins repository then attaches a listener, shows the container and gives it a dark background.

```cpp
RECT rc;
::GetClientRect(hMyWindow, &rc);
err = pCustomUIMgr->CreateVideoContainer(&pVideoContainer, hMyWindow, rc);

pVideoContainer->SetEvent(&myVideoContainerEventListener);
pVideoContainer->Show();
pVideoContainer->SetBkColor(RGB(30, 30, 30)); // Dark background
```